Kwame leads a mobile team that exports Claude Code telemetry. When a session goes wrong, he wants to read what the model answered, but the replies in his log viewer are redacted. He added a setting to the repository's project settings and saw no change.

The variable is `OTEL_LOG_ASSISTANT_RESPONSES`. Setting it to `1` includes the model's response text on `assistant_response` OpenTelemetry log events. Claude Code ignores it in project and local settings, so it belongs in the shell, user settings, or managed settings.

```bash
export OTEL_LOG_ASSISTANT_RESPONSES="1"
claude
```

When the variable is unset, Claude Code uses the value of `OTEL_LOG_USER_PROMPTS`, the switch that includes user prompt text. Setting `0` keeps responses redacted even when `OTEL_LOG_USER_PROMPTS` is set. OpenTelemetry monitoring reads its variables at startup, so a change made in a settings file needs a relaunch.